**Publishing Protected Resource Metadata from a C# MCP server**

A Model Context Protocol (MCP) client that receives a `401` fetches the server's Protected Resource Metadata (PRM) to learn which authorization server issues its tokens and which scopes exist. If the MCP endpoint is `http://localhost:3000/mcp`, the path is `/.well-known/oauth-protected-resource/mcp`. In the MCP C# SDK, the method that publishes it is `AddMcp`, placed after `AddAuthentication(JwtBearerDefaults.AuthenticationScheme).AddJwtBearer(...)`. Below, `mcpServerUrl` holds the MCP endpoint URL and `issuer` holds the authorization server's issuer identifier.

```csharp
.AddMcp(options =>
{
    options.ResourceMetadata = new()
    {
        Resource = mcpServerUrl,
        AuthorizationServers = { issuer },
        ScopesSupported = ["mcp:tools"],
    };
});
```